# Who decides what Claude is used for? Classification and its consequences

Every offering built on Claude Platform has two sides: instructions travel to Claude, and output returns. Classification asks who controls each side. When a builder's own customers (end customers) can instruct Claude freely and receive open-ended output, they decide what Claude is used for, and the offering is *promptable*. When the product reliably limits either side, the product decides, and the offering is *non-promptable*.

## Three places to hold control

- **On the way in.** In a meeting recap, the builder is the sole author of the instructions, and people get a summary.
- **On the way out.** A shopping assistant accepts questions in shoppers' own words but returns only the builder's listings.
- **On both sides.** A fraud check is triggered by a purchase, and the person sees "approved" or "declined."

All three are typical non-promptable offerings, provided the product enforces the limit.

## When the classification is needed

A builder settles the classification of each offering before serving end customers with Enterprise Frontier Safeguards (EFS) or with zero data retention (ZDR), where the distinction applies on certain models. The question matters most to builders who want to serve end customers who aren't eligible, whose product uses Claude in more than one way, or who plan to change what end customers can enter or see.

## What follows from it

The classification selects the requirements that the offering must satisfy. Two practical outcomes depend on it: the set of end customers the offering can serve, and the number of user profiles the builder needs. For EFS, the detailed rules appear in the requirements for promptable and non-promptable offerings.